An in-house lawyer at a media group keeps the list of items needed to close each deal in a spreadsheet and sends the executives a weekly update. She suspects they read only part of it and wants her assistant to know how all this works.

The final part of the M&A module in the corporate-legal plugin's cold-start interview, from Anthropic's claude-for-legal repository, covers the closing checklist and deal team briefing. It asks where the checklist lives (Excel, Smartsheet or a deal management tool) and who owns updates to it. It asks how the deal team is briefed: daily, weekly or milestone-based, and by email, Slack or call. Its last question is what the business side actually reads versus what is for the file. Her answers go into `## M&A` in the plugin config.